REVIEW.md, the code review instructions in the anthropic-sdk-typescript repository, includes a rule about comments. Two kinds are reported as Important, the category used alongside functional bugs. One is a comment that restates the code. The other is a comment that runs past three lines on a symbol that is not public.